Before opening her booking site to the public, Ingrid wants a pass over the code for common attack openings, with the worst findings listed first.

The command-development skill in the plugin-dev plugin (anthropics/claude-plugins-official) offers an example Claude Code slash command for this, `.claude/commands/security-review.md`, run as `/security-review`:

```markdown
---
description: Review code for security vulnerabilities
allowed-tools: Read, Grep
model: sonnet
---
```

Its body tells Claude to check for SQL injection risks, cross-site scripting (XSS), authentication/authorization issues, insecure data handling, and hardcoded secrets or credentials. It also lists practices to verify: input validation, correct output encoding, secure defaults, safe error messages, and logging with no sensitive data. For each issue, Claude is asked to give the file and line number, a severity (Critical/High/Medium/Low), a description of the vulnerability and a recommended fix, and to prioritize issues by severity.